**`manage_zapier_connections` for connecting an app**

`manage_zapier_connections` is the Zapier MCP tool that the build-connector skill in Anthropic's small-business plugin calls, with the app's `selected_api` identifier, to check the connection to the app's own account. If none exists yet, the tool returns an auth URL, which Zapier's error text calls `connectAuthUrl`. Claude shares it and asks the owner to confirm once connected. The owner signs into the tool on Zapier's page, never in chat. Nothing can run until that happens, so the skill treats the click as the natural consent moment.